# Choosing query parameters when listing project tag values

List Project Tag Values returns the values on a tag key's list. It belongs to the Claude Admin API for project tags, in beta for eligible Claude Enterprise organizations, and its path is `GET /v1/organizations/apps/project_tag_keys/{project_tag_key_id}/values`. All of its query parameters are optional, and the questions below decide which ones to send.

**Can the key be listed at all?** Settle this before anything else. When the key's `allow_any_value` is `true`, the request fails with HTTP `400` and the code `tag_key_not_list`. A leftover list from the time before the key was switched to allow any value makes no difference.

**Do you need archived values?** If not, send nothing: the boolean `include_archived` is `false` by default, and archived values stay out of the result. Set `include_archived=true` when you want them alongside the rest.

**Are you looking for values that start with certain text?** Send `prefix`. It keeps only the values that begin with that text and ignores letter case, so `prefix=fin` would match both `Finance` and `finops`. A value such as `Refinancing`, which has those letters in the middle, would not match. The text must be between 1 and 256 characters, so omit the parameter when there is nothing to filter on instead of sending an empty string.

**How many items should a page hold?** The `limit` parameter controls this. Twenty items is the default, `1` is the minimum and `100` is the maximum. A short suggestion menu can ask for a handful, while an export of a long list needs fewer requests at `limit=100`.